**Q:** My class is `InventoryLookupImpl`, and Claude's tool calls come back named `inventory_lookup_impl`. Ugly. Where does that come from, and can I pick something nicer? Anthropic Java SDK, tool added with `addTool(...)` on the beta `MessageCreateParams` builder.

**A:** That string is the default tool name: the SDK takes the simple name of your tool class and converts it to snake case. To override it, put `@JsonTypeName` on the class. The SDK uses the annotation's value as written.

```java
@JsonTypeName("check_stock")
@JsonClassDescription("Check how many units of a product are in stock")
static class InventoryLookupImpl {

    @JsonPropertyDescription("The product code")
    public String sku;
}
```

Claude's tool calls carry the tool's name, so `toolUseBlock.name()` now returns `check_stock`. Update any dispatch code that compares against the old `inventory_lookup_impl` string.